# How to turn off up-front thinking on Claude Sonnet 5.5

Claude Sonnet 5.5 doesn't accept `thinking: {"type": "disabled"}` in a Claude Messages API request. Its error message directs you to a different value, `between_tools`.

**1. Send `between_tools`, with effort at `high` or below.** Effort is the level set in `output_config.effort`. The relevant request fields look like this:

```json
{
  "thinking": {"type": "between_tools"},
  "output_config": {"effort": "high"}
}
```

**2. Expect some thinking blocks.** With this setting Claude Sonnet 5.5 does not think before it responds. The short updates that it writes between tool calls are still returned as thinking blocks.

**3. Avoid `xhigh` and `max`.** Some Claude models limit effort while thinking is off through `"disabled"` or `"between_tools"`. On them, either of those two levels returns a 400 `invalid_request_error`:

```text
output_config.effort 'xhigh' is not supported when thinking is disabled on this model. Use effort 'high' or below, or enable thinking.
```

**4. Hold effort constant.** Models with this limit also return a 400 when effort changes mid-conversation while thinking is off. The error identifies the message that introduced the new level by its position, written `messages.N`.

**5. Turn thinking back on when you need more range.** For effort above `high`, or effort that varies between turns, omit `thinking` or send `thinking: {"type": "adaptive"}`. The value `"enabled"` is rejected by these models.

**6. Apply the setting to Claude Sonnet 5.5 only.** Every other model answers `between_tools` with a 400 that starts `"thinking.type.between_tools" is not supported for this model.` For those models, leave out `thinking` or send a type they accept.